**Working out who triggered a Claude Code token exchange**

To tie a cloud credential exchange by the Claude Code agent proxy back to its origin, start with the session whose request caused it. Its ID can arrive as "cse_01HX..." or as "session_01HX...", depending on the tagged form the session's credential presented, and it is stored in `session_id`. The agent owning that session ("cagt_01HX...") is in `agent_id`, left empty for sessions without an owning agent. `credential_id` ("apc_01HX..."), `profile_id` ("capp_01HX...") and `target` ("aws" or "gcp", for example) describe the credential used. All five belong to the Compliance API activity `ccr_agent_proxy_anthropic_oidc_token_exchanged`.